**The Project or folder picker in Claude Cowork**

**Project or folder** is the picker in Claude Desktop that points a Claude Cowork session at a folder on your computer. On accounts where **Chat** and **Cowork** are separate options:

1. Select **Cowork** in the message box.
2. Click **Project or folder** below it.
3. Select a folder from the list, or click **Add folder** at the end of the menu to browse for one.

Local folders require Claude Desktop. The claude.ai version of this picker reads **Project** and lists your projects.